A chief technology officer has to pick a model for a coding agent and wants test criteria that another company has actually used.

Anything, a startup whose agent builds software for non-technical users, ran structured evaluations before choosing. Anthropic's case study lists four criteria. The first was compliance with user instructions. The second was the ability to build relatively complex applications. The third was performance across many rounds of tool calling and error correction in long conversations. The fourth was precision and recall with minimal hallucinations, meaning invented output.

Marcus Lowe, co-founder of Anything, reported the result: "Claude models came out on top in those evaluations, so they became the best fit for our agent architecture." The ranking is Anything's own finding, from tests run for its own agent design.